**Can I let teammates into my Cowork project, ideally some of them without edit rights?**

Yes, if you're on a Team or Enterprise plan, which are the plans where project sharing is available. Projects in Claude Cowork share the same way as projects in Claude. You can give people in your organization either "Can view" or "Can edit" access, and you can change or remove that access later. For teammates who shouldn't edit, choose "Can view."

Two conditions are worth checking. Group sharing is in beta and is for Enterprise plans. Projects on the new version of projects, also in beta, can't be shared, so this sharing applies to classic projects.